Group direct messages in Slack accept few changes through the Claude Tag API (beta, Claude Enterprise organizations only). Four requests return `400`: a setup request for one that isn't set up, settings sent in a setup request or an update, attaching a Claude Tag Bundle, and removal. A setup request with no settings object returns `200`, as for a read, provided the group direct message is already set up. Detaching a Bundle that a person attached is allowed.